`classifyAllShell` is a setting covered in the auto mode guidance for `settings-hipaa.json`, the example file that an organization deploys as Claude Code's `managed-settings.json`. According to the HIPAA settings example README in the anthropics/claude-code repository, the setting changes nothing in that file until the organization adds managed allow rules, meaning allow permission rules defined in managed settings.